Admins on Claude Team and Enterprise plans gained a new option on October 8, 2026: they could opt in to a public beta that puts chat and Cowork in one place. Team and Enterprise were the two account types listed for the release. Anthropic announced the beta that day in its changelog, and the product it named was unified Claude.